**Prepping a call when an admin hasn't made the plugin available**

Some Claude Cowork users have their plugins managed by an admin and may find that the one they want for call prep hasn't been made available yet. They can still get a prep sheet by typing the request as an ordinary prompt and skipping the plugin step. The step they leave out is adding the Sales plugin, home of the /call-prep skill.